Keeping a cached prompt prefix useful is one reason to stay at fast speed after Claude returns a rate limit error. A prefix cached by `speed: "fast"` requests isn't shared with standard-speed ones, so dropping the setting and resending misses the prompt cache. Letting the SDK retry automatically means waiting for fast capacity instead. An application that prefers not to wait can accept the miss, catch the error, and send the request again with `speed: "fast"` removed, which is the fallback to standard speed.